**Review: a draft Anthropic API cheat sheet**

A teammate drafted four lines of notes on calling Claude through the Anthropic API. The review comments check each line against the evaluation output recorded in the Claude Cookbook guide "Retrieval augmented generation," published July 2, 2024.

> 1. The API key must be passed when the SDK client is created.

Change requested. Passing the key directly when creating the client is valid, but it is one of two options. The key can also be specified through an environment variable, `ANTHROPIC_API_KEY`. The line should list both.

> 2. To get a one-token answer, set the temperature.

Incorrect. Temperature governs the randomness of the model's output generation. The setting that restricts Claude's response to a single token is `max_tokens`, given the value 1 in the request:

```
"max_tokens": 1
```

> 3. Temperature: see line 2.

Replace this with its own definition: temperature controls how random the generated output is.

> 4. Prefilling with `{` gives cleaner JSON.

Correct in direction, but it needs a definition and a scope. A prefill is text placed at the start of Claude's response for Claude to continue. Here the prefill is one character:

```
{
```

Suggested wording: "For Claude 3-era models, as described in July 2024, starting the response with `{` causes Claude to skip the preamble and output JSON directly, which is more concise and easier for programs to parse." The model generation and the date should stay in the note, since the behavior was described for those models.